The data residency rate of 1.1× is reflected in Claude Code's session cost figure. When a response from the Claude API is billed at that rate, Claude Code multiplies the list price of that response's tokens by 1.1. The status line's cost field shows the same total, and the multiplied figure also counts toward `--max-budget-usd`.